Rahul Sengottuvelu, Chief Technology Officer at Ramp, was asked by Boris Cherny what he would advise other CTOs who are working out how to adopt agents. The exchange came near the end of an "Office Hours with Boris Cherny" conversation titled "Building for the model that doesn't exist yet." Sengottuvelu granted that a lot of progress had been made in models and said, "We have great tools at our disposal." He then named what he thought people overlook: the rate of change, and how much things have been changing over the last few years.